A platform engineer at a logistics firm has been asked to script how her organization's Slack workspaces are managed for Claude Tag, and she first wants to know which calls exist. The Claude API's beta organization endpoints cover this with three operations, all under `/v1/organizations/claude_tag/slack_workspaces`:

```
GET  /v1/organizations/claude_tag/slack_workspaces
GET  /v1/organizations/claude_tag/slack_workspaces/{id}
POST /v1/organizations/claude_tag/slack_workspaces/{id}
```

The first is List Slack Workspaces, which returns the set-up workspaces that the organization owns. The second is Get Slack Workspace, which returns one workspace and its settings. The third is Update Slack Workspace, which changes the settings that a workspace stores. Her script can therefore list the workspaces, read the one she cares about, and change it. The two single-workspace operations share a path and differ by method: GET reads and POST updates.